A Code user who updated to Claude Desktop v2.31226.0 (2026-10-08) found that "This computer" began clean, without the earlier machine-wide environment variables. The variables were not lost: the release copied them into environments it created for the user. To see which one a given session had been launched from, the user could check that session's Environment card. From this version, Code's environment variables lived on saved environments.